**Retiring a workspace with the Anthropic Python SDK**

Someone who looks for a way to delete an organization workspace in the Anthropic Python SDK will find that the beta workspaces resource has no delete method. What it offers is archiving, performed as a POST to /v1/organizations/workspaces/{workspace_id}/archive, with a `BetaWorkspace` object as the result. The call for this is `archive` on `client.beta.organization.workspaces`.

```python
# client: an Anthropic Python SDK client
archived = client.beta.organization.workspaces.archive(workspace_id)  # BetaWorkspace
```